**Telling which Anthropic account a bucket check concerns**

Anthropic reaches a customer-owned bucket for Claude on Google Cloud's Agent Platform through accounts with different kinds of access: `read`, `verify`, `ingest`, `media_erasure` and `maintenance`, a set that may be extended. When bucket verification fails a check about one of those accounts, the Claude API's beta data controls response names its kind of access in the failed check's `role` field. Checks unrelated to these accounts report `role` as `null`.